**Q: Max length for a tool name in an MCP connector going into Anthropic's directory?**

The limit is 64 characters. Tool names in an MCP connector submitted to Anthropic's directory must be 64 characters or fewer, so a name of exactly 64 characters is acceptable and one of 65 is too long.

The rule applies to every tool your server exposes, so check the whole list before you submit. If a name runs long because it's trying to explain the tool, shorten it and put the explanation in the tool description, which should state precisely what the tool does and when to invoke it.